A business school lecturer preparing a class on international expansion wants a documented case of how quickly a software startup set up operations in another region at a customer's request. Vega's Claude customer case study supplies one with a timeline. Vega, a cyber defense company based in North America, needs to serve organizations with compliance, privacy and data sovereignty requirements in every region. One customer needed EU data residency for GDPR.

Vega responded by standing up a dedicated control plane in Frankfurt, running Amazon Bedrock's EU-hosted Claude models. The work took under three weeks. Amazon Bedrock was also the channel through which Vega delivered Claude inference to its customers generally.